**Same trusted org, an API key and a routine token: are they handled alike?**

*Both came from an organization on our trusted list for Managed Agents sandboxes, so I assumed the migration skips both.*

It skips only the API key. In the migration steps for `limited` cloud sandboxes in Claude Managed Agents (beta), an API key or access token from a trusted organization isn't counted as another organization's key, so it stays in place. A Claude Code routine token, which code sends to a `/v1/claude_code/routines/` URL, still counts as another organization's key even when a trusted organization owns it, so move its calls during the migration. Don't test that token, because a valid request starts a run.

The API key that stayed is temporary too. In a separate job, move its remaining calls out and remove it.